**How to find out how Anthropic handles personal data**

Anthropic, which develops Claude, publishes its explanation of personal data handling in three places. These steps lead to them.

1. **Know the three resources.** They are the Privacy Policy, the Data Processing Addendum, and Anthropic's Help Center articles.

2. **Identify the situation.** Anthropic handles personal data in two situations. In the first, the data comes to Anthropic directly from consumers. In the second, Anthropic acts as a processor for its customers. A processor is a party that handles personal data on behalf of another.

3. **Treat the resources as a set.** Taken together, the Privacy Policy, the Data Processing Addendum and the Help Center articles explain both situations. A consumer who gives data to Anthropic directly and a customer for whom Anthropic acts as a processor both find their case within these three.

4. **Keep the worldwide scope in mind.** A reader may arrive with a question about GDPR, the European Union's General Data Protection Regulation. Anthropic's approach to data privacy and security is wider than that regulation: the company assesses privacy laws and regulations from around the world, and it assesses them together with the needs of its customers.